**Federation scope and `workspace_id` for an EFS service**

*Unattended service, Workload Identity Federation. Which scope for EFS onboarding, and how do I pin the workspace for inference?*

For Enterprise Frontier Safeguards (EFS) onboarding calls, which are the user profile and eligibility list calls that onboard a customer, a workload uses a Workload Identity Federation token with the `workspace:developer` scope. Those calls accept a credential for any workspace in the organization that carries your customers' traffic.

Messages API requests are where the workspace matters. If your federation rule covers more than one workspace, set `workspace_id` in the federation token exchange, and requests made with that token go through that workspace. Check the value carefully, because a request through the wrong workspace can succeed without EFS.